**MCP connector availability, platform by platform**

The MCP connector lets Claude Managed Agents use Model Context Protocol (MCP) servers, and it has beta status on four platforms:

- Claude API
- Amazon Bedrock
- Claude Platform on AWS
- Claude Models on Google Cloud (Anthropic managed)

Amazon Bedrock departs from the usual setup twice. Server URLs give way to AgentCore Gateways, and the default permission policy differs.